Labeling the rows of a Claude Code usage table takes a small branch in the code, since the Claude Code Analytics API identifies some activity by email address and other activity by the name of an API key. Both identities live in the `actor` object. Read `email_address` when its `type` is `user_actor`, and read `api_key_name` when its `type` is `api_actor`. The organization is not part of that object; a UUID in the record's own `organization_id` field identifies it.